**`subject_prefix` and `claims` in a federation rule**

`subject_prefix` is the federation rule setting that Workload Identity Federation on Claude Platform compares with the `sub` claim of an identity provider's JWT. Letter case matters in the comparison. A value that ends in `*` matches as a prefix, and any other value must match `sub` exactly. The rule's `claims` map adds further conditions: every key in it is compared with the top-level JWT claim of the same name.